Restricting a Glean search to a particular app requires knowing how that app is spelled in the API. Google Drive is `gdrive`, Atlassian Confluence is `confluence` and Atlassian Jira is `jira`. Slack, GitHub, Gmail, Salesforce, Notion, Linear and Asana are `slack`, `github`, `gmail`, `salesforce`, `notion`, `linear` and `asana`. All are lowercase app names, and Anthropic's enterprise-search skill (claude-tag-plugins repository) gives them in its Glean API reference as the common datasource values.